Yuki, an engineering operations manager, has given several groups their own managed settings. A few new hires belong to none of those groups, and she asks what they will get.

In `rbac_groups` mode, members who are in no RBAC Group listed in `rbac_group_order` receive the default Claude Code managed settings. The Claude beta API exposes these defaults on their own path:

```
GET  /v1/organizations/claude_code/managed_settings/rbac_group_default
POST /v1/organizations/claude_code/managed_settings/rbac_group_default
```

Yuki uses `GET` to see what the new hires currently receive. With `POST` she can set the defaults or replace them, and sending `null` clears them. The same `POST` covers all three cases, so clearing the defaults is done with `null` on this path.